**Decision guide: diagnosing a failing C++/CLI wrapper**

WinForms and WPF apps use the native Zoom Video SDK through a wrapper written in C++/CLI, which bridges .NET and native C++. The Video SDK Windows guide in the Zoom plugin, a partner-built part of Anthropic's knowledge-work-plugins repository, lists five common wrapper errors. Start by asking when the failure occurs.

**The project does not build.**

- If the linker reports `LNK2020: unresolved token`, a native .lib is missing. Open Linker → Input → Additional Dependencies and add it.
- If the compiler reports `C3767: candidate function not accessible`, the public API is exposing native types. Replace them with `void*`, or wrap them in a managed class.

**The project builds but throws at runtime.**

- `BadImageFormatException` signals an x86/x64 mismatch. Set the Platform Target to match the native SDK.
- `ObjectDisposedException` means that code used the wrapper after Dispose. Check the `m_disposed` flag.
- `AccessViolationException` inside a callback means that the garbage collector moved the managed object. The native handler needs a `gcroot<T^>`:

```cpp
class NativeEventHandler : public INativeEventListener {
private:
    gcroot<MyLibraryWrapper::ManagedWrapper^> m_managed;  // GC-safe ref
```

**None of the five matches.** The guide's wrapper checklist names the tool expected at each crossing between managed and native code, and the wrapper can be compared against it. Callbacks rely on `gcroot<T^>` in native handler classes. Strings pass through `marshal_as<std::wstring>` or `gcnew String()`. An array heading into native code takes `pin_ptr`, while native data coming back is copied with `Marshal::Copy`. Callbacks surface as C# events, with the firing thread and threading requirements documented.